A hook callback in the Agent SDK can itself fail, and the question then is whether the action it was attached to should still go ahead. Developers who want a failed callback to stop the action, rather than let it run, have an option for this as of Claude Code 2.1.317: the callback is given `onFailure: "block"`.